The explicit limit on schema complexity in Claude structured outputs is a single rule: each request may include up to 256 tools marked `strict: true`. No other explicit limit exists, although some rules and limits differ on Claude 5.5 and earlier models, and separate internal limits apply to the size of compiled schemas. Limits are in place because the Claude API compiles JSON schemas, and compile time grows as schemas become more complex. Capping complexity protects against compilation times that run excessively long.